# Paired types and unions in the Claude beta Messages API

Some objects in the Claude beta Messages API come in pairs, with one member carrying `Param` in its name. Others are unions, where a value is one of several named types. The citation, code execution and cache types show both patterns.

The citation pair differs in two ways. `BetaCitationConfig`, with the singular "Citation", has a boolean `enabled` whose default is false. `BetaCitationsConfigParam`, with the plural "Citations", also has a boolean `enabled`, and there the field is optional.

The code execution output pair has matching fields. `BetaCodeExecutionOutputBlock` and `BetaCodeExecutionOutputBlockParam` each consist of `type: "code_execution_output"` and a string called `file_id`.

Code execution result content is both a pair and a union, with three members on each side:

| `BetaCodeExecutionToolResultBlockContent` | `BetaCodeExecutionToolResultBlockParamContent` |
|---|---|
| `BetaCodeExecutionToolResultErrorObject` | `BetaCodeExecutionToolResultErrorParam` |
| `BetaCodeExecutionResultBlock` | `BetaCodeExecutionResultBlockParam` |
| `BetaEncryptedCodeExecutionResultBlock` | `BetaEncryptedCodeExecutionResultBlockParam` |

The first row breaks the naming habit of the other two. The word `Object` is replaced by `Param`, whereas the other names simply gain `Param` at the end.

`BetaCacheMissReason` is a larger union, with six member types. Three of them are `BetaCacheMissModelChanged`, `BetaCacheMissSystemChanged` and `BetaCacheMissToolsChanged`.